**The structure of "AI Fluency for creative work" on Claude Academy**

Claude Academy hosts a course titled "AI Fluency for creative work". Its lessons are grouped into seven sections, which run in this order: Introduction, The Creative Lenses, The AI Fluency Framework, The Inner Loop, The Outer Loop, Putting it all together, and Conclusion and badge.

The Introduction holds one lesson, "Welcome to AI Fluency for creative work". After it comes The Creative Lenses, a section with two lessons. The first is "The creative value lens" and the second is "The production lens".

The third section, The AI Fluency Framework, contains the lesson "The 4D Framework". The two sections that follow each carry one lesson named for a pair of terms beginning with D. The Inner Loop is where Description and Discernment are taught, and The Outer Loop is where Delegation and Diligence are taught.

A learner reading the outline from top to bottom therefore meets the two lenses before the framework, and the framework before either loop. Description and Discernment come ahead of Delegation and Diligence, because The Inner Loop is listed before The Outer Loop. The course then moves to Putting it all together and finishes in Conclusion and badge.